**Q: I'm an admin. I pushed `sshHostCommands` through our server-managed settings, assuming that would reach everyone, but no connections appear in Claude Desktop. Why?**

Claude Desktop ignores `sshHostCommands` when it arrives through server-managed settings. To distribute these command-based SSH connections, put the key in a managed settings file or an MDM policy on each computer; Desktop takes managed entries from one such file or policy.

The key's scope is user or managed, so an individual can also add it to `~/.claude/settings.json`. Nothing is configured by default, and the desktop app is the only thing that reads it. Check versions as well: it requires Desktop v3.6556.0 or later on macOS or Linux, or v4.16336.0 or later on Windows, with a Claude account sign-in.